**Async tools alongside server tools, thinking and `thread`**

Async tools on the Claude Messages API defer the results of slow custom tool calls. Server tools, the MCP connector and programmatic tool calling may appear in the same request, but their calls can't be async. Thinking blocks in earlier responses are supported; read the tool use guidance on async tools before you add or edit the wait tool entry mid-conversation, or edit or drop an earlier call or result. The `thread` field is supported with limits, so review those limits before sending it.